How a customer learns that a Claude model is about to retire depends on where the model is used. On a cloud platform, whether a partner runs it (Amazon Bedrock, for example) or Anthropic does (Claude Platform on AWS, for example), the customer should look up the applicable retirement dates directly. On the Claude API, a customer with an active deployment of the affected model also hears from Anthropic through a retirement email.